# How to ask a teammate whether they still use your Claude Code plugin

Claude Code records plugin usage on the machine of each person who installed the plugin and doesn't report it to the author. When the users are teammates, ask them to run these four commands at the Claude Code prompt in a session on their own machine.

1. **Open `/plugin` and look at the Installed tab.** A marketplace plugin that the teammate installed and left enabled is moved beneath a **Not used recently** header once it has gone unused for at least 14 days and 10 sessions. Have them read the last-used time in the plugin's details too. Both signals are missing when their organization sets `strictKnownMarketplaces`, and some kinds of plugin, such as favorites, never get the header.

2. **Run `/skill-doctor`.** The report gives each skill's cost and how often the skill gets used. It flags any skill that is in Claude's skill listing but has never been invoked, and plugin skills are included. In an interactive session the report opens in the **Stats** tab of the `/plugin` manager.

3. **Run `/doctor`.** This checkup goes through every user-installed skill, MCP server, and plugin and recommends disabling those that were not used. Ask whether your plugin is among the recommendations.

4. **Run `/usage`.** On a Pro, Max, Ultra, Team, or Enterprise plan, the breakdown shows what share of recent usage went to skills, subagents, plugins, and MCP servers.

Steps 1 and 3 speak to the plugin as a whole, step 2 points to individual skills that never run, and step 4 shows how large the plugin's portion of the total is.